**Q: Can an agent built on the Claude Agent SDK actually run the tests it writes, or does it only produce the test file?**

It can run them. With `Bash`, the tool for terminal commands, enabled, the agent can take on tasks that require executing code. Pre-approve `Bash` in the options and give it a prompt covering the whole cycle. In Python, inside an async function:

```python
async for message in query(
    prompt="Write unit tests for utils.py, run them, and fix any failures",
    options=ClaudeAgentOptions(
        allowed_tools=["Read", "Glob", "Bash"],
        permission_mode="acceptEdits",
    ),
):
    print(message)
```

Here `utils.py` is the file under test, and the `acceptEdits` permission mode auto-approves file edits. In TypeScript, set `allowedTools: ["Read", "Glob", "Bash"]` and `permissionMode: "acceptEdits"` and use the same prompt.